Version 2.1.324 is the minimum Claude Code release for changing colors in the Code tab of the Claude desktop app, and later versions qualify as well. Anthropic attaches that requirement specifically to color changes. It belongs to desktop theming for Claude Code, the mod-based feature offered in the desktop app's Code tab.